**Q: Validating MCP headers against the body. Header has 42, body has 42.0. Mismatch?**

Treat them as equal. Under SEP-2243, the Model Context Protocol (MCP) proposal created on 2026-02-04 for the Streamable HTTP transport, servers that process the body must reject requests whose header values don't match the body. For integer parameter values, though, servers SHOULD compare the header value and the body value numerically instead of as strings. With a numeric comparison, `42.0` and `42` count as the same value, whereas a plain string check would flag them as different.

Note that this is a SHOULD-level recommendation and is stated for integer parameter values. The SEP is a Final historical record, so verify against the current MCP specification.